The terminal says "Server listening on http://localhost:3001/mcp", yet Kwame, a backend engineer trying UI work for the first time, sees no panel and no button anywhere. He suspects his build is broken.

A running server alone does not display the UI of an MCP App, the interactive interface that a Model Context Protocol server supplies as a resource. Rendering is the job of an MCP host, and that host must support MCP Apps. Kwame has several options. Claude on the web and Claude Desktop both support MCP Apps, though a local server must first be exposed to the internet, for example through a `cloudflared` tunnel. The other route is basic-host, the test host in the `modelcontextprotocol/ext-apps` repository, which he can point at `http://localhost:3001/mcp`. Once his tool is called there, basic-host fetches the UI resource and renders it in a sandboxed iframe.